**`strictAllowlist` in the TypeScript Agent SDK**

`strictAllowlist` is a boolean field of `SandboxNetworkConfig`, the sandbox network type in the TypeScript Agent SDK. When `true`, it denies sandboxed commands access to hosts outside the network allowlist instead of prompting. In-process tools such as WebFetch aren't gated by it. The field is honored only from user settings, managed settings or CLI `--settings` settings, and a value in project settings is ignored. It defaults to `false` and requires Claude Code v2.1.219 or later.

```typescript
strictAllowlist?: boolean;
```